**Q: How specific should I be about build and test commands in a CLAUDE.md for Claude Code?**

Write the exact command and attach a short usage note where one helps. CLAUDE.md is the project context file Claude reads at the start of each session. The example in Claude Academy's AI-native SDLC playbook, for an insurer's customer portal, has this Commands section:

```markdown
## Commands
- Build: make build
- Test: make test (unit), make itest (integration, needs docker)
- Lint: make lint (runs in CI; fix before pushing)
- Run: make run (portal on :3000, claims-api on :8000)
```

The parenthetical notes carry what the command name alone doesn't: which test target is unit and which is integration, that integration tests need docker, that lint runs in CI and should be fixed before pushing, and which ports the two services use.